Most sampling arguments are simply removed during an upgrade to the `anthropic` Python SDK 1.x, but a call whose dependence on one is evident, such as a documented need for determinism, can keep it. The call must pin a model that accepts the parameter (Claude Sonnet 4.6 is one) and must send API version `2023-06-01`. The value then travels in `extra_body`, which the SDK merges unmodified into the JSON body.

```python
# 0.x
client.messages.create(..., model="claude-sonnet-4-6", top_k=40)

# 1.x
client.messages.create(..., model="claude-sonnet-4-6", extra_body={"top_k": 40})
```